**I come back to the same project in Claude Desktop on Claude for Government every few days. Does anything carry over from one session to the next, or do I have to restate my preferences every time?**

Something does carry over. Each project in Claude for Government has a memory, which holds short notes between sessions, such as your preferences and the decisions made along the way. If you settled on an approach or stated how you like things done, that is the kind of note a project's memory carries into later sessions. Chat conversations inside the project can read that memory. Expect brief notes from it; the files you add to the project are something Claude reads from disk when it needs them.